**Q: New here. My Claude Fable 5 responses contain thinking blocks. What am I supposed to do with them when the user sends a second message?**

A: Send them back exactly as you received them. For Claude Fable 5 and Claude Mythos 5, launched June 9, 2026, a multi-turn conversation that stayed on the same model had to pass thinking blocks back unchanged. Store them alongside the rest of the assistant's turn, and include them unmodified in the next request.

Don't expect those blocks to hold a transcript of the model's reasoning. Both models never returned the raw chain of thought. The `thinking.display` setting defaulted to `"omitted"`, and `display: "summarized"` gave readable thinking summaries.